A lender is expanding into a new state, and its licensing coordinator, Abdul, has two kinds of record to enter in nCino Mortgage: licenses held by individual loan officers and a license held by an organization. He wants to know whether Claude can handle both.

nCino Mortgage Admin MCP, a Claude marketplace plugin for administrators, lists state license tools for each kind. For loan officers:

```
ncino_mortgage_create_loan_officer_state_license
ncino_mortgage_get_loan_officer_state_license
ncino_mortgage_list_loan_officer_state_licenses
```

For organizations:

```
ncino_mortgage_create_organization_state_license
ncino_mortgage_get_organization_state_license
```

Both groups have a create tool and a get tool, and the loan officer group shown here also has a list tool, whose name ends in the plural `licenses`. Abdul can add the organization's license and each loan officer's license through conversation with Claude.